Kofi is backfilling years of customers into the Claude API. His export has sign-up dates like `2024-03-05` with no time, plus a few corporate clients whose contracts start next month.

The sign-up moment goes in `onboarded_at`, within `external_user_details` on the beta Create User Profile endpoint (`POST /v1/user_profiles`). It records when the entity opened its account with the platform. For an `application` profile (an individual end-user), that is when the user signed up. For a `passthrough` profile (a company the platform resells Claude access to), it is when the company became the platform's customer.

The value must be a complete RFC 3339 timestamp, such as `2024-03-05T09:30:00Z`, and no more than 1 minute in the future. Kofi's bare dates and next month's start dates don't qualify. The legacy `user-profiles-2026-03-24` and `user-profiles-2026-08-18` beta headers don't accept `external_user_details`.